Allowing outbound connections to only the issuer's own host may not be enough for single sign-on on a self-hosted Claude Managed Agents server. Signing keys are fetched from the host in `issuer_url` and also from the host of the `jwks_uri` that the OpenID Connect discovery document gives, so a restricted network admits the pair. An operator who wants no traffic to the issuer at all can supply the keys as a JSON Web Key Set file instead. The path of that file goes in `jwks_file`, in the same `auth.issuers` entry.